While reviewing his team list at a retail chain, Jonas notices that a menu item showing combined access exists for some employees and is missing for others. He suspects a bug.

The item is "View effective role" on Claude Enterprise plans, found in the "⋮" menu under Organization settings > Members. It appears only when two conditions both hold: the member's role is set to "Custom," and at least one custom role is assigned to them through a group.

His store analyst has the built-in User role. Members with a built-in role (User, Admin, Owner, or Primary Owner) get their permissions directly from that role, so there is nothing to compute and the option isn't shown. His new buyer is set to "Custom" but belongs to no group with a custom role yet, which explains why the option is missing for her too.